Blocking a domain for Claude in Slack, or changing which GitHub repositories it works with, is an edit to a named set of tool access. The same set also holds instructions, the plugins that are loaded, and service credentials, and each of these can be changed programmatically. The set is a Claude Tag Bundle. The Claude Tag API (beta, available only to Claude Enterprise organizations) both modifies a Bundle's contents and attaches the Bundle to a workspace or channel.